**How can I check which service tiers handled one particular API key's traffic last week, ignoring the rest of the org?**

Filter by workspace and key, then group by tier. This Python call uses the Usage and Cost Analytics API, which is in beta:

```python
client = anthropic.Anthropic()

rows = client.beta.organization.analytics.usage.list(
    starting_at="2026-09-01T00:00:00Z",
    ending_at="2026-09-08T00:00:00Z",
    workspace_ids=["wrkspc_01JwQvzr7rXLA5AGx3HKfFUJ"],
    api_key_ids=["apikey_01Rj2N8SVvo6BePZj99NhmiT"],
    group_by=["service_tier"],
)

for row in rows:
    print(f"{row.group.service_tier}: {row.usage.total_tokens}")
```

Different filters combine with AND, so only that key's requests in that workspace count. You get one row per tier, each totaling the whole range. Substitute your own IDs, which you can find through the List Workspaces and List API Keys endpoints or in the Claude Console. The `api_key_id` dimension applies only to Claude Console organizations.